**Tool arguments arrive as keys, not as properties (Claude API beta, C#)**

An inventory tool might receive a whole number under `quantity` and a piece of text under `item`. In a reply from `client.Beta.Messages.Create`, the Anthropic C# SDK does not deliver those values as properties of a class. They come in a read-only dictionary from `string` to `JsonElement`, so the code indexes by argument name and then extracts the value. That dictionary is `BetaToolUseBlock.Input`, reached after `TryPickToolUse` succeeds on a `BetaContentBlock`.

```csharp
if (block.TryPickToolUse(out BetaToolUseBlock? tu))
{
    int quantity = tu.Input["quantity"].GetInt32();
    string item = tu.Input["item"].GetString()!;
}
```